A WinForms application can show a DevExpress report viewer or print preview with `ReportPrintTool`, and it can open the built-in End-User Report Designer with `ReportDesignTool`. The Dx Reporting plugin for Claude includes a skill for these tasks and for integrating DevExpress Reports into WinForms applications more generally. That skill is listed as `devexpress-reports-winforms`.